**Per message or per conversation: how long does an orchestration mode last?** *I assumed I'd flag each hard question one at a time.*

It lasts for the session. In Anthropic's Claude Platform example, which runs `claude-opus-5-6`, orchestration mode is a switch you turn on once and leave on until you turn it off. While it is active, the model puts maximum thoroughness behind each substantive request. It scouts the task itself first, and then its default move is to fan the work out to parallel subagents (separate agent conversations that each take a piece of the job). Flagging requests one by one describes the off state: with the mode off, the same orchestration tool returns to per-request opt-in.